**I'm new to tracing. Can OpenTelemetry show me how long Claude takes to start streaming, and which calls were streamed at all?**

Yes, both are on the `anthropic.messages.create` span that the Anthropic SDK and the Claude API emit for Messages requests. `gen_ai.response.time_to_first_chunk` is a `double` that measures the seconds until the stream's first `content_block_delta` event. Only the spans of a streaming response have it, and only if the stream has such an event.

To identify streamed calls, check the boolean `gen_ai.request.stream`. It is `true` when the request sets `stream: true`. In every other case the attribute is absent rather than `false`, so find non-streamed requests by testing for the missing attribute.